**Pattern: fetch the `ant` token inside the loop, not before it**

Shell scripts that call the Claude API repeatedly over a long period can authenticate with the OAuth token from an `ant` CLI login. Where the script obtains the token decides whether it keeps working.

Capturing the token once at the top and storing it in an environment variable is fragile. The token is short-lived, and a copy passed that way is never refreshed automatically, so a long run outlasts it. Calling `ant auth print-credentials` again before expiry solves this, because the command refreshes the token if it needs to. Placing the substitution in the request does so on every pass:

```sh
while true; do
  curl https://api.anthropic.com/v1/messages \
    -H "Authorization: Bearer $(ant auth print-credentials --access-token)" \
    -H "anthropic-version: 2026-10-21" \
    -H "content-type: application/json" \
    -d '{"model": "claude-opus-5-6", "max_tokens": 1024, "messages": [{"role": "user", "content": "Hello"}]}'
  sleep 600
done
```

The `--access-token` flag yields the bare token that the header needs. It always reads from a profile (a named set of `ant` config and credentials): the one you name, or else the active one. An exported `ANTHROPIC_API_KEY` has no effect on credential printing, so the loop sends the profile's token even in a shell that holds a key.

If the loop began life as an API-key script in curl or httpx, replace its `x-api-key:` header as well. OAuth tokens are sent on `Authorization: Bearer`, which makes the conversion a change of header and not merely a different value in the old one.